`callZoomAPI`, the JavaScript backoff example in the rate limiting guide of the Zoom plugin for Claude, treats a 429 response carrying a `Retry-After` header as a daily limit. It computes the time until that datetime, then sleeps and retries only if the wait is positive and under 86,400,000 ms (24 hours). Otherwise it throws a daily rate limit error.

```javascript
const retryAfter = response.headers.get('Retry-After');
if (retryAfter) {
  const waitMs = new Date(retryAfter) - Date.now();
  console.warn(`Daily limit hit. Retry after: ${retryAfter}`);
  if (waitMs > 0 && waitMs < 86400000) {
    await sleep(waitMs);
    continue;
  }
  throw new Error(`Daily rate limit hit. Retry after ${retryAfter}`);
}
```